When a client project ends at a web-design consultancy, someone has to retire the separate Claude area that the project used. A developer is scripting that step and hunts for a delete permission to put in the script's policy.

On Claude Platform on AWS, the area is a workspace, and the matching operation is archiving. The workspace routes map to these AWS IAM actions, each prefixed with `aws-external-anthropic:` in a policy:

```text
POST /v1/organizations/workspaces               CreateWorkspace
GET  /v1/organizations/workspaces               ListWorkspaces
GET  /v1/organizations/workspaces/{id}          GetWorkspace
POST /v1/organizations/workspaces/{id}          UpdateWorkspace
POST /v1/organizations/workspaces/{id}/archive  ArchiveWorkspace
```

The script needs `ListWorkspaces` to find the tagged ID (`wrkspc_...`) and `ArchiveWorkspace` to retire it. `UpdateWorkspace` does not cover the archive route. CloudTrail logs all five as Management events, its class for control-plane operations.